**Q: I'm fairly new to all this. I set up an agent on Claude Opus 5.5 in Claude Managed Agents and never turned on any reasoning option. Does that mean it just answers without thinking first?**

No, thinking is available to your agent without any setup. Claude Managed Agents uses adaptive thinking on every model except the Claude 4.5 models, so an agent on Claude Opus 5.5 runs with it. "Adaptive" means that Claude itself determines whether to think and how much, so the amount of thinking isn't fixed in advance.

You didn't miss a switch, either. The platform sets the thinking configuration, and agents have no `thinking` field. If you later move the agent to a Claude 4.5 model, such as Claude Haiku 4.5, the mode becomes extended thinking with a fixed budget.